A support bot opens a message thread (beta `message-threads-2026-08-12`, Messages API server-side conversation storage) on `claude-opus-5-6` with `max_tokens=16000` and top-level `cache_control={"type": "ephemeral"}`. For its second turn it trims the payload to the new messages, yet those settings reappear exactly as before. A Python implementation that sends `thread` itself writes the trio identically into all three of its `client.beta.messages.create` calls: create, continue and unthreaded. The rule behind this is that a continue request must use the same fixed fields as the create request that began the thread.